Priya runs marketing for a small online furniture shop and has started buying ads on X, formerly Twitter. She wants Claude's help with planning campaigns, checking spend and reading results, and she is looking for one package that covers the whole job. The Claude marketplace lists a plugin for this called X Ads - Automations.app. It contains 12 skills for X Ads (Twitter Ads), and together they cover campaign planning, delivery, creative, audiences, conversion tracking, attribution and optimization. Every one of the 12 skills is read-only, according to the listing. To get the plugin, Priya opens its marketplace page and selects "Add to Claude."